`DELETE /v1/organizations/spend_limits/{spend_limit_id}` removes a per-user spend limit override in the Spend Limits API, which is available to Claude Enterprise organizations only. Afterward, the member falls back to any inherited seat-tier, group, or organization default. Rows at those three levels cannot be deleted through this endpoint. The request needs an Enterprise Admin API key with the `write:spend_limits` scope. In the Python SDK's beta namespace:

```python
client = anthropic.Anthropic()

deleted_spend_limit = client.beta.organization.spend_limits.delete(
    "spl_01RsTuVwXyZaBcDeFgHiJk"
)

print(f"id: {deleted_spend_limit.id}")
```